A data scientist, Yuki, works in a company whose Claude access runs through Google Cloud, and she signs in with `gcloud`. She wants to inspect one strand of an agent session but has no idea where her project and workspace belong in the request.

On Google Cloud (Anthropic managed), Get Session Thread, the beta Managed Agents endpoint that retrieves one execution thread of a session, places both in the URL:

```bash
curl https://claude.googleapis.com/v1/projects/$ANTHROPIC_GOOGLE_CLOUD_PROJECT/locations/global/workspaces/$ANTHROPIC_GOOGLE_CLOUD_WORKSPACE_ID/invoke/v1/sessions/$SESSION_ID/threads/$THREAD_ID \
    -H 'anthropic-version: 2026-10-21' \
    -H 'anthropic-beta: managed-agents-2026-04-01' \
    -H "Authorization: Bearer $(gcloud auth application-default print-access-token)"
```

The host is `claude.googleapis.com` and the location is `global`. After the `invoke` segment comes the usual path, `/v1/sessions/$SESSION_ID/threads/$THREAD_ID`. The bearer token is the output of `gcloud auth application-default print-access-token`. Yuki sets the project, workspace, session and thread variables, then sends the call with both Anthropic headers.